**Who can help when the Compliance API won't turn off?**

*I've been trying to disable Anthropic's Compliance API for our organization and can't do it. Who should I be talking to?*

Ask your Anthropic account team, or contact Anthropic support at https://support.claude.com.

Normally you disable it with the **Compliance API** toggle that was used to enable it. One known reason this doesn't work is Enterprise Frontier Safeguards: a Claude Console organization that has it can't turn the Compliance API off itself, because Safety Cases and Access Transparency depend on the API.

Before you raise the request, weigh the data loss. Activity Feed activity and, for Claude Enterprise organizations, local session transcripts aren't captured while the API is off, and they can't be recovered after it comes back on.